# Upgrade questions from a team with TypeScript and Go services

A team calls the Claude API from a TypeScript web tier and a Go worker. It is adopting `@anthropic-ai/sdk` v1 and the Go SDK v2, which send API version `2026-10-21` and define `MessageParam` as a union of user, assistant, and system message types.

**Why does our `StoredMessage` interface stop compiling?**
TypeScript doesn't let an interface extend a union or a class implement one. Convert it to an alias, or base it on one role's type, such as `UserMessageParam`.

```typescript
// Before
interface StoredMessage extends Anthropic.MessageParam {
  id: string;
}

// After
type StoredMessage = Anthropic.MessageParam & { id: string };
```

**Is `typeof message.content === "string"` still enough before mapping blocks?**
Not for a `BetaMessageParam`, whose `content` may be `undefined`. Use `Array.isArray(message.content) ? message.content.map((block) => block.type) : []`. Type annotations written as `BetaMessageParam["content"]` pick up `undefined` as well, and `BetaMessageContentParam` is the type to use for user or assistant content.

**Must the Go worker rewrite how it builds messages?**
No change is needed where it relies on `NewUserMessage`, `NewAssistantMessage`, `NewBetaUserMessage`, or the `ToParam` methods on `Message` and `BetaMessage`.

**Will the Go request bodies differ?**
The message JSON is what v1 produced. The one exception is key order within a beta system message, which matters if a test compares serialized text.

**The worker converts messages with `mcp.ToMessage`. Does that behave the same?**
It is stricter. Where v1 passed any role through, v2 returns an `*mcp.UnsupportedValueError` unless the role is `user` or `assistant`.